**I'm rewriting my Claude app's system prompt and hoping for a modest improvement. How can I tell ahead of time whether my eval could even show it?**

Look at the pilot, the small initial run that you do before the full eval. Take its noise floor, meaning how much the scores move when nothing about the app has changed, and put that next to the size of the change you hope to see. If the improvement you expect is smaller than the noise floor, a difference between the old and new prompts can't be told apart from ordinary variation. This comparison is one of the minimum checks before the first paid full run of a Claude eval, so the mismatch shows up before the money is spent.